Long-term success in an enterprise AI transformation is tied, in Anthropic's view, to how soon an organization makes governance and compliance a priority: the sooner it does so, the better the transformation turns out over time. The company makes this claim while advising organizations on establishing an AI governance framework, meaning policies that manage risk while enabling innovation, in its Enterprise AI Transformation Guide.